**How do I add a teammate to one workspace on Claude Platform on AWS? I was going to script it with the Admin API.**

Use AWS IAM for this. Claude Platform on AWS doesn't currently offer workspace member management, so you can't add users to or remove them from individual workspaces. Access is governed by AWS IAM policies that reference the workspace's ARN, which has this format:

```text
arn:aws:aws-external-anthropic:{region}:{account-id}:workspace/{workspace-id}
```

Organization membership also goes through AWS IAM in place of the Admin API. Some parts of the Admin API are unavailable on Claude Platform on AWS, though not the whole API: its workspace endpoints still let you create, rename, and archive workspaces.